**The `/autocompact` command in Claude Code**

`/autocompact` sets how full Claude Code's context window is allowed to get before the automatic compaction pass runs, the pass that replaces the conversation with a structured summary. Its argument is a token count:

```
/autocompact 500k
```

Changing the count shifts the timing of that pass, making it happen earlier or later. The value being set is called the auto-compact window. `/compact` is a different command, which performs a compaction when you run it.